`list_time_off_requests` is the Gusto tool that the payroll-prep skill in Anthropic's Small Business plugin uses for leave taken, called for the pay period with `status: approved`. Each approved day is paid as paid time off (PTO) or sick time, not as worked time. A pending request is treated as a flag. The tool withholds the notes on requests, and the skill tells Claude not to ask for them.